**Tool reference: Ableton Knowledge**

Ableton Knowledge, an experimental Claude marketplace plugin made by Ableton, lists nine tools. When a user asks about an Ableton product, Claude looks for relevant answers in four kinds of material: product manuals, official release notes, knowledge base articles and video tutorial transcripts. The tool names line up with those kinds of material.

| Material | Tool names |
|---|---|
| Product manuals | `search_live_manual`, `search_push_manual`, `search_move_manual`, `search_note_manual` |
| Official release notes | `search_release_notes` |
| Knowledge base articles | `search_knowledge_base` |
| Video tutorials and their transcripts | `search_videos`, `search_transcripts` |
| Not a search tool by name | `get_ableton_knowledge_info` |

The manuals are the one kind of material split by product, with a separate tool named for each of Live, Push, Move and Note. Release notes and the knowledge base have a single tool each, and two tool names relate to video. Eight of the nine names begin with `search_`; the exception is `get_ableton_knowledge_info`.

The plugin's listing attaches a caution to whatever these searches return: "Results may be incomplete, outdated, or incorrect." It tells users to always verify important information against official documentation, and it describes the plugin as a prototype rather than an official Ableton product.